**Q: Several Claude Code plugins from one marketplace broke at once. How can I tell whether the marketplace's name is the cause?**

Run `claude plugin list` or open the **Errors** tab in `/plugin`. When a registered marketplace's name imitates an official Anthropic one, both report each affected plugin with a message that begins like this:

```text
Claude Code refuses the marketplace name "anthropic-plugins-v2"
```

The marketplace's own error is worded differently:

```text
Claude Code refuses this marketplace's name: it looks like one of Anthropic's own
```

Your version matters here. Before v2.1.282, `claude plugin list` and `/plugin` reported those plugins as failed to load without naming the marketplace's name as the cause, so on an older build the absence of these messages doesn't rule it out.